**Delivering SPIRE tokens without Kubernetes**

A workload on a virtual machine or bare-metal host still needs a regularly refreshed JWT-SVID (its signed SPIFFE identity token) to federate with the Claude API. The handoff happens through a directory that two processes share: the workload reads the token file there, and a system service running next to it writes the file. That service is spiffe-helper, the same utility that Kubernetes deployments run as a sidecar container.